"Can we leave the cluster on auto-upgrade?" asks an engineer whose agents reconcile stock counts for a warehouse app on Google Kubernetes Engine (GKE). The team plans to install release 0.16.0 of self-hosted Claude Managed Agents.

For that release, the answer is no: stay on GKE 1.35 and hold automatic upgrades. GKE can't move a cluster back to an earlier minor version, so an unwanted upgrade can't be reversed that way.

Two version numbers govern GKE's Agent Sandbox add-on, which supplies the controller that the sandbox pods need:

- **1.35.2-gke.1269000** is the lowest GKE version that the add-on works with.
- **1.36.3-gke.1767000** is the dividing line. On anything earlier, an install uses the add-on's `v1alpha1` API, and an automatic GKE upgrade can break the sandboxes.

The team therefore needs a 1.35 cluster at 1.35.2-gke.1269000 or later, with automatic upgrades held.